For prototypes and widgets, one plugin in the Claude marketplace presents itself as a Lovable/Bolt/v0 alternative. Its listing further claims that it is an alternative to Artifacts and Gamma that carries zero Claude branding, and that users can build sales pitch decks, develop websites and write supporting code for web applications with it. The plugin is Send, which turns HTML created in Claude into a link to share.